`ANTHROPIC_AUTH_TOKEN` and `ANTHROPIC_API_KEY` should not both be set in the environment of a Claude API client. The API key takes precedence over the token, and some older major versions of the SDKs send both headers. A stale key therefore produces a 401 `authentication_error` even though the token is valid. Remove the variable that you do not mean to use. To authenticate with the token:

```bash
unset ANTHROPIC_API_KEY
```